Querying business data directly from the terminal is possible when Claude Code is connected to Windsor.ai. Six kinds of data are offered: marketing, sales, CRM (customer relationship management), ecommerce, finance and analytics. They come from 325+ business data sources, including Google Ads, Meta, HubSpot, Salesforce, Shopify, Stripe and hundreds more. Those claims, the 325+ figure included, appear in the Claude marketplace listing for the plugin named Windsor.ai Ads and Marketing Data.